The `session.status_idle` event is where a refusal shows up in Claude Managed Agents. When a safety classifier stops a response, the refused turn ends and the session goes idle, which puts this event in the session's stream. Its `stop_reason.type` and `stop_details.type` fields are the ones to check for `"refusal"`. Streaming refusals in Managed Agents are always on and are in beta on the Claude API and Claude Platform on AWS, for all models.